# Design note: piloting Claude Tag in an organization that used the earlier Claude in Slack

**Goal.** Try Claude Tag, the version of `@Claude` with one admin-provisioned identity for the team, with a few Slack channels first.

**Rejected: uninstall the old app and install a new one.** There aren't two apps to swap. The earlier Claude in Slack and Claude Tag are versions of a single `@Claude` Slack app, so migration involves no uninstall. The app and the handle stay. If the earlier install predates a permission Claude now uses, `@Claude connect` says so during pairing, and a Slack admin approves an install that goes over the existing app.

**Rejected: put non-pilot channels on the old version.** Each workspace and channel has a **Claude Tag version** setting, where **New** is Claude Tag and **Legacy (disabled)** is the earlier app. Pairing defaults every workspace and channel to **New**, and **Legacy (disabled)** can't be chosen as a value to switch to. The earlier app is retired, so it offers neither a holding place for other teams nor a rollback path for the pilot channels.

**Chosen: restrict where Claude operates.** Admins can limit Claude Tag to specific channels, which suits a pilot. The pilot's boundary is then a set of channels rather than a split between versions.

**Preparation.** The New version starts with no access of its own, so the admin adds the connections that the pilot channels need, including GitHub access for code work.

**Exception.** A Team plan organization with the single **Respond in channels** switch has no **Claude Tag version** controls and nothing to migrate.